**Ten pre-built agent roles for finance work**

Ten is the number of pre-built agent roles that Anthropic counts among its offerings for front- and back-office work at financial firms. Those roles sit alongside connectors, plugins and partner apps that use MCP, the Model Context Protocol. Anthropic's guide to Claude for the financial industry groups all four under one name, the Claude ecosystem for financial services.